**`/cost`, `--max-budget-usd` and model calls made by mods**

`/cost`, `$.session.usage()`, `--max-budget-usd` and Claude Code's cost and token metrics all track usage. Claude Code 2.1.325 (November 13, 2026) changed each of them to include the calls that a Claude Code mod makes through these two functions:

```
$.model.complete
$.model.classify
```